**Q: I cloned build-with-claude into an odd directory and symlinked the skill into `~/.claude/skills/m5-onboard/`. Won't that break how `install_apps.py` finds the buddy bundle?**

It won't. The m5-onboard skill's `install_apps.py`, the script that copies MicroPython apps to an M5Stack device, locates the repo's `buddy/device/` directory by taking `os.path.realpath(__file__)` and walking up from the script's own location. The skill, which ships in the cwc-makers plugin, says this works for any clone location, including symlinked skill installs at `~/.claude/skills/m5-onboard/`.

One condition applies: this lookup is the second step in resolving `--src buddy`. If the `M5_BUDDY_DIR` environment variable is set, it overrides the repo's `buddy/device/` directory.